A developer who needs integration guidance for the Zoom Video SDK on iOS is pointed to https://developers.zoom.us/docs/video-sdk/ios/, while one looking up API classes is pointed to the class index at https://marketplacefront.zoom.us/sdk/custom/ios/annotated.html. These two links are the docs anchors of the iOS Reference Map (`ios-reference-map.md`), which ships with the partner-built Zoom plugin for Claude in anthropics/knowledge-work-plugins on GitHub.